**Q: Sandboxes lose their outbound connections now and then, and the egress gateway seems to be running out of memory. We upgraded self-hosted Claude Managed Agents on Kubernetes from 0.17.0. Ideas?**

Check the gateway's memory limit. With less than `1Gi`, the egress gateway can run out of memory and cut off your sandboxes. When upgrading from 0.17.0 or earlier, you need to set the limit yourself in two cases: you pass `--reuse-values` to the upgrade, or your sandbox values file has a lower limit. In either case, set `egress.gateway.resources.limits.memory` to `1Gi`:

```yaml
egress:
  gateway:
    resources:
      limits:
        memory: 1Gi
```